Fatima upgraded a framework across a whole web application, and her branch now changes about 900 files. She asks Claude Code for a deep pre-merge bug hunt and is refused before any review begins.

Ultrareview, the research preview cloud review started with `/code-review ultra`, checks the diff before any review work runs. By default, a branch review can include up to 500 changed files and 8,000 changed lines. The exact values can change, so the refusal names the limits in effect, along with the size of the diff and the files with the most changed lines. That list shows Fatima where the bulk of her change sits.

Opening a pull request doesn't get around the check. Claude Code refuses a too-large pull request the same way, naming its file and line counts but leaving out the per-file breakdown.